A stolen connect token, the credential that a cluster or host uses to connect a Claude Enterprise MCP tunnel, gives its holder one ability: taking requests that were meant for the MCP servers behind the tunnel. The token alone does not let the holder read those requests. Revocation limits the ability further. After an Owner revokes the token, the holder can go on taking requests only over connections that are already open, and only until those connections end. Requests taken this way can fail.